According to its listing in the Claude marketplace, the Dynatrace plugin accepts questions asked in plain language. The listing says the answers are "grounded in what's actually happening in your environment, not just documentation summaries." The environment in question is the user's Dynatrace environment, which the plugin connects to Claude Code.